**Q: If three commands in a row each take 20 seconds, do I nudge Claude Opus 5.6 about speed three times? And should I strip old nudges out afterward?**

Send the reminder as a system message whenever a command exceeds 15 seconds, but no more than once per minute, so slow commands within the same minute don't each get one. Don't strip anything: every reminder stays in the conversation history.

```text
One of your commands was slow. From now on, make slow commands finish sooner. Still run every test and check you normally would, just as often, including the slow ones. Split slow commands, such as test suites, into parts that don't depend on each other and run them at the same time in one tool call. When you write a script to check or measure something, make it finish in about a minute, unless you need a longer run to get a reliable answer. Don't save time in a way that could overload the computer, damage the user's project, or make the results less reliable. Before deleting something you didn't create, look at what it contains, and ask first if it holds anything the user didn't mention. Still ask for authorization when you normally would, and keep working if the user asked you to.
```

It is meant for Claude Opus 5.6 tasks that lose time to tests, builds, and scripts.